# How to find the cause of a Claude Tag API `404` that has no error code

The Claude Tag API is a beta for Claude Enterprise organizations only. A `404` without `error.details.error_code` can point to a bad ID, a missing beta header or an organization without access. These steps tell the causes apart.

**1. For a channel setup request, check Slack first.** Set Up Slack Channel confirms four conditions before it proceeds: the channel is in the workspace, it isn't archived, Claude's Slack app can see it, and the workspace has the app installed. When your organization owns the workspace through an Enterprise Grid, the installation must be on the Grid.

**2. List your workspaces.** Use the key and headers from the failed request, and apply no filter. Because this request names no resource, its status isolates the problem.

**3. Act on the status of that list request.**

- `200`: an ID in the failed request's path, body or query is the cause. It names something that wasn't found, something that isn't your organization's, or an Enterprise Grid workspace that isn't set up yet.
- `404`: either the beta is missing or the API isn't enabled for your organization, and both make every endpoint return `404`. Confirm that yours is a Claude Enterprise organization, and send this header:

```text
anthropic-beta: experimental-claude-tag-2026-10-21
```

- Any other status: fix that error before you go further.

**4. Refresh stored IDs.** A saved channel or workspace ID that returns `404` belongs to a resource that was removed or got another ID. Find the workspace in the list from step 2, or find the channel by Slack's own IDs. If the list request failed as well, the saved ID might still be valid, so keep it while you fix that failure.